"Third way engineering," the philosophy behind Rocket Money's Rowan assistant, treats a subscription cancellation as a procedure a computer runs over and over until it breaks. Chase Adams, VP of AI Engineering, said the break usually comes from a website changing. An agent then steps in, figures out where the procedure failed, self-heals the process, and turns it back into code that runs on autopilot again. Adams told Anthropic that Agent Skills was where the idea clicked for the team.